**Q: Gauges are the go-to for showing progress against a goal, so I figure Anthropic's data-visualization skill recommends them first. Does it?**

**A:** It doesn't. For performance versus target, the data-visualization skill in the Data Analyst plugin (anthropics/knowledge-work-plugins) names the bullet chart as the best choice. The gauge appears only as an alternative, and only for a single KPI (key performance indicator).

When several KPIs need to be shown at once, the skill moves to a different recommendation: small multiples, meaning a grid of small charts side by side. The alternative it lists for that case is a dashboard with separate charts.